**Our agency moved us from the browser version of Claude to the desktop app. Can I bring my old work along, or am I starting from zero?**

You can bring it along. Claude Desktop has an import for anyone who used Claude for Government Web, which is the web app, and now uses Claude Desktop connected to Claude for Government. It copies your conversations, projects, and files from the web app into Claude Desktop.

The import leaves some content behind. It covers the projects you created and the files you added to them, but not projects that other people shared with you. You also need to have had an account on the web app under the same work email address that your Claude Desktop account uses.